Hosts on the general safety blocklist are the sole exception to what `unrestricted` networking opens in a Claude Managed Agents (beta) cloud sandbox. Code in the sandbox can send requests to every other host on the internet. The blocklist should not be read as an allowlist: it sets no limit on which other sites the agent reaches and no limit on what the agent does on them.